An operations lead asks what happens if Claude Code's organizational safeguard hits an error while watching installed plugins. Would every plugin action suddenly be blocked?

In the sec-default mod's check that keeps a person's mod from running the model's call before it is allowed, a failure refuses only what matched a remembered call. When nothing matches, no policy is read at all, except for a write where managed settings list a mod. Writes have one more rule. sec-default takes its own look at where a path leads, and where that look tells nothing, the write counts as matched. The exception is when the folder's list shows no link of that name, wherever such looks are held. A mod here means a Claude Code plugin whose behaviour lives in a hooks module.